"Confirm Required Credentials" is step 2 of the Web Component View runbook in the Zoom plugin for Claude, from Anthropic's knowledge-work-plugins repository. According to the runbook, a Zoom Meeting SDK Web Component View integration needs Meeting SDK app credentials (Client ID/Secret), a Meeting SDK signature/JWT generated on the backend, and the meeting identifiers, namely `meetingNumber` and the password. A ZAK, the credential that the runbook ties to host start flows, is also required when needed.